**We already verify signature, issuer and audience on Claude Code self-hosted session tokens. Is the role claim worth bothering with?**

Yes, it's a required check. Session tokens aren't the only tokens issued for Claude Code self-hosted environments (public beta on Team and Enterprise plans). Environment secrets, runner tokens, and work orders are signed by the same key set, and they carry different roles. Reject any token whose `ccr:role` claim is not exactly `session_worker`.

In Python, after decoding the token with `PyJWT` into `payload`:

```python
if payload.get("ccr:role") != "session_worker":
    raise ValueError("token is not a session_worker token")
```